Whenever the museum's ticketing team adds a parameter to their Go pricing function, someone forgets to update the separate JSON text that tells Claude which arguments exist. The two have drifted apart twice already.

The tool runner in the Claude API's Go SDK (beta), which runs tools when Claude calls them, removes that second copy. The handler given to `toolrunner.NewBetaToolFromJSONSchema` takes a struct as its input type. That struct carries `jsonschema:` tags, and the SDK reflects on it to generate the tool's JSON input schema.

```go
type TicketInput struct {
	Adults   int `json:"adults" jsonschema:"required,description=Number of adults"`
	Children int `json:"children" jsonschema:"required,description=Number of children"`
}
```

A handler declared as `func(ctx context.Context, input TicketInput) (anthropic.BetaToolResultBlockParamContentUnion, error)` reads `input.Adults` and `input.Children` from the same type that produced the schema. The team passes only a name, a description and this handler, and adds a new parameter by adding a tagged field.